An internal observation changed which AI provider sat under Novus: no one on Pendo's engineering team used the originally chosen provider for their own coding. Up to then, Pendo had been working with that other provider and attempting a harness of its own. According to Zain Lakhani, Pendo's Chief AI Officer, the company responded by examining Claude Code, and from there it arrived at Claude Managed Agents, on which Novus runs.